A 404 while connecting stops the TypeScript reference custom tool loop for Claude Managed Agents (beta), yet no failure on an already open event stream does. Stream errors always reconnect because certain runtimes report a timeout with an error type of their own. Connection errors pass a stricter filter:

```typescript
if (!(error instanceof Anthropic.APIError)) throw error;
const status = error.status ?? 500;
if (status < 500 && ![408, 409, 429].includes(status)) throw error;
```

Only 408, 409, 429, 5xx and a missing status survive it. Before the next attempt the loop waits 1000 ms, having closed the previous stream with `stream?.controller.abort()`.